**If I export Claude traces to a third-party observability vendor, Anthropic's retention rules still govern that copy, don't they?**

No, the delivered copy is governed by the vendor's rules. Adding a telemetry destination, the OpenTelemetry setting that names where traces go, makes Anthropic send traces of your organization's Claude Platform activity to the third-party provider's OTLP/HTTP endpoint that you specify. Delivery takes place in accordance with your provider terms and access controls.

From that point the service you chose holds the data, outside Anthropic. How long it is kept and who can reach it depend on that service's retention and access controls.